The Cost page in the Claude Console, at platform.claude.com/cost, helps users understand their spending across different models. Costs can be viewed for an individual model or for all models combined. A monthly breakdown shows costs for specific months, and a daily cost chart visualizes spending over time. The page is visible to the Developer, Billing, and Admin roles.